**Worked Example: Reviewing a Distribution Plan with Optilogic**

Consider a hypothetical planner who has connected Claude to Optilogic, a supply chain plugin from the Claude Marketplace, and who must review a distribution plan before presenting it to finance. Each stage below draws on a capability that Optilogic's listing claims.

**Stage 1: Understand demand.** The planner starts by asking where demand arises. Optilogic says it analyzes demand by SKU (stock-keeping unit, a single product item) and by location, and that it traces how the network serves it.

**Stage 2: Examine routing.** Next the planner asks whether goods could move differently. The listing says the platform answers both strategic and tactical routing questions, with cost savings and service level improvements as the goals.

**Stage 3: Stress-test the plan.** The planner then wants to know how the plan holds up when conditions change. Optilogic describes stress-testing a plan against real-world variability, and gives demand swings, delayed lead times and capacity shocks as examples.

**Stage 4: Compare alternatives.** With several candidate plans in hand, the planner turns to comparison. The listing says Optilogic compares multiple scenarios and performs sensitivity analysis at scale, which tests how results shift as inputs change. Output and critical insights are auto-generated.

**Stage 5: Prepare the result.** Finally the planner needs something that finance can act on. Optilogic says it translates optimization model outputs into decision-ready formats, and names finance as one audience alongside planners and executives.